**Q: Halfway through deploying Claude in Foundry, a screen asked me for an industry and wanted me to agree to some Marketplace terms. Did I click into the wrong thing?**

You're in the right place. The first time you deploy a Claude model in Microsoft Foundry, the flow includes an Azure Marketplace step, since Claude usage in Foundry is billed through the Azure Marketplace. You need to review the Azure Marketplace terms, select an industry, and then select **Agree and Proceed**. That button accepts the terms and subscribes you to the Azure Marketplace offer. After that you continue to the deployment configuration, where you set the deployment name, model version and region scope, and then select **Deploy**.